**Q: Just checking my understanding: if I shrink the screenshot, the click coordinates Claude returns have to be scaled back up before I execute them?**

That's correct. Claude returns coordinates in the display space you declared, meaning the dimensions of the resized screenshot, so they need mapping back to your native screen. Anthropic's May 13, 2026 article "Best practices for computer and browser use with Claude" does this with a helper called `scale_coordinates`:

```python
def scale_coordinates(api_x: int, api_y: int, display_w: int, display_h: int,
                      screen_w: int, screen_h: int) -> tuple[int, int]:
    screen_x = int(api_x * (screen_w / display_w))
    screen_y = int(api_y * (screen_h / display_h))
    return screen_x, screen_y
```

Here `api_x` and `api_y` are the returned click coordinates, `display_w` and `display_h` describe the image you sent, and `screen_w` and `screen_h` describe the real screen. The article warns that forgetting this step leaves every click consistently offset.